**Replace, remove, turn off: what these data controls API actions leave unchanged**

Three actions in the beta data controls API, replacing, removing and turning off, change which key or bucket is set for an end customer in Enterprise Frontier Safeguards (EFS, beta) on Claude Models on Google Cloud (Google managed). None of them releases the old resource. Whoever holds that key or bucket must keep it working in Google Cloud afterward, since Anthropic still needs it for the data already stored.